The Nutshell CRM listing on the Claude marketplace says that users who connect a Nutshell account to Claude can ask questions about their pipeline, look up contacts, track leads and surface sales insights. It names three occasions for doing so: prepping for a call, checking the status of a deal and reviewing team performance. Nutshell is the CRM (customer relationship management) product that holds this data.